The Claude Code VS Code extension gained three additions in version 2.1.325. Prompt suggestions now appear wherever the terminal shows them, and Tab accepts the suggested next prompt. This entry in Claude Code's settings.json turns them off:

```
promptSuggestionEnabled: false
```

The second addition is a Console sign-in that creates no API key. The third is a field for pasting the redirect URL when signing in to an MCP server from the panel in SSH, WSL and container windows.